**Message thread helper: dropped streams**

The SDK message thread helper manages a message thread, the beta Claude Messages API feature that stores a conversation on the server briefly. It replays the conversation once on errors such as `thread_not_found`, but it does not retry a dropped stream. That recovery belongs to the calling code. To re-send the interrupted turn, call the helper's send method with no messages. In Python (`anthropic` 2.2.0 or later), where `thread` was created by `client.beta.messages.thread(...)`, the call is:

```python
thread.send()
```